**Glossary: terms used when timing a Claude application**

The `/claude-api latency-optimize` workflow uses the terms below when it shortens the wait in an application built on the Claude API.

**Time to last token (TTLT).** The duration of the full task. An agent that calls Claude five times and runs four tools has a TTLT covering all nine steps.

**Time to first output (TTFT).** The delay before the first text or tool call appears. It is the alternative to TTLT when deciding which latency metric to optimize. Thinking does not end this interval: if Claude thinks before it responds, the clock runs until the text or tool call that comes after the thinking.

**Time to first visible output.** Another name for TTFT as defined above.

**p50.** The typical request, also called the median. Half of all requests finish faster and half finish slower.

**p90.** Slow requests, meaning the slowest 1 in 10.

**p99.** The slowest requests, meaning the slowest 1 in 100. This figure needs many tasks before it can be relied on. Computed from a few dozen tasks, it is a hint and should be reported as one.

**Eval.** The project's own test of answer quality, scored for the current setup and for each change so that a faster result can be checked for worse answers.

**"Quality not checked".** The label placed on timing results from a project that has no eval. Such a project can measure that a change was faster, but it has no means of showing whether the answers stayed as good, so its changes remain proposals.